**Q: I found the method for sending chat messages to a Managed Agents session, but I can't find the one for submitting tool output. What's it called?**

It's the same method. In the Python SDK for Claude Managed Agents (beta, header `managed-agents-2026-04-01`), `client.beta.sessions.events.send(session_id, events=[...])` carries both, and the event's `type` tells them apart. Each event holds `content` as a list of text blocks.

```python
client.beta.sessions.events.send(
    session_id,
    events=[{"type": "user.message", "content": [{"type": "text", "text": "Deploy main to staging."}]}],
)

client.beta.sessions.events.send(
    session_id,
    events=[
        {
            "type": "user.custom_tool_result",
            "custom_tool_use_id": call_id,
            "content": [{"type": "text", "text": "Deployed to staging."}],
            "is_error": False,
        },
    ],
)
```

`user.message` is what you say to the agent, and `user.custom_tool_result` is the output of a custom tool your code ran. In the second call, `call_id` is the `id` of the `agent.custom_tool_use` event you're answering.